**Getting from approval to the setup prompts**

Two questions await each organization of an approved Claude Platform company: does it process PHI, and is its use internal or for customers? The usage answer has to reflect what the organization really does, and a **Customer use** selection isn't reversible by the company. To reach these prompts, go to the Verification Portal at portal.anthropic.com, find the beta program **Enterprise Frontier Safeguards** under **Programs**, and click whichever setup button is displayed, for example **Finish setup**.